A developer arriving from the AWS Console for the first time doesn't need a Claude Console user made in advance, since one is provisioned just-in-time at that initial sign-in. What the developer then sees belongs to the Claude Platform on AWS organization, because signing in via the AWS Console limits the Claude Console to that scope. The visible sign of it sits at the sidebar's bottom-left and reads **Account managed by AWS**.